`workday-tools-only` is a skill in Sana from Workday, a Claude marketplace plugin. It is meant for a Workday session that has tools but cannot read MCP (Model Context Protocol) resources, meaning that there is no `ListMcpResourcesTool` or `ReadMcpResourceTool`. In that situation, the skill tells Claude to prefer `list_workday_plugin_skills` and `get_workday_plugin_skill` as the substitute.